Claude Fable 5 (`claude-fable-5`) and Claude Mythos 5 (`claude-mythos-5`) both have a 1M token context window. A context window is the amount of text, counted in tokens, that a model can work with at one time. Adaptive thinking is always on in both of these Anthropic models. The two are the same underlying model, with Claude Mythos 5 having safeguards lifted in specific areas.